An engineer on a code-migration tool has been rebuilding the agent's plan by hand, sketching it from event logs after each large job. He would prefer to read the plan as the agent wrote it.

On Claude Managed Agents (beta), that plan is a dynamic workflow, which the agent writes and uses to start a run. No stream or endpoint returns it, so the way to read it is to ask the agent that wrote it. Once the work is done, he sends a `user.message` to the same session asking the agent to print the workflow word for word and not to start another run.

The request is a paid turn in that session. If a teammate or coding assistant sends it for the session's owner, the owner should hear about the cost and approve it first, unless an earlier approval covers it.